**Self-test: Enterprise Frontier Safeguards access**

Answer these four problems about Enterprise Frontier Safeguards (EFS), which is in beta, and then compare with the key. Access Transparency, used in the first two, records Anthropic personnel access to the data it covers.

1. On Claude Models on Google Cloud (Anthropic managed), an admin turns off Anthropic Human Review for one workspace. What happens to Access Transparency?
2. A company approved to offer EFS to its customers has three organizations, and one of them carries customer traffic. Where do the special Access Transparency rules apply?
3. On Claude Platform on AWS, which blocks EFS for an organization: HIPAA readiness, or a Business Associate Agreement (BAA) alone?
4. The **Enterprise Frontier Safeguards** card in the Verification Portal shows **View**, and the application's page has no **Finish setup** button. What comes next?

**Answer key**

1. It turns on for that workspace and can't be turned off. On that platform and on Claude Platform, turning on EFS or attaching a customer-managed key has the same result.
2. They apply only in the organization with the customers' traffic. This holds on Claude Platform, Claude Platform on AWS and Claude Models on Google Cloud (Anthropic managed). The Anthropic account team can tell the company which organizations and workspaces have Access Transparency.
3. HIPAA readiness blocks it, because an organization with it turned on can't get EFS. A BAA with nothing else doesn't stand in the way on this platform.
4. The company waits for Anthropic's decision. **View** means that an application exists, and **Finish setup** would have led to the terms. Only eligible organizations can get EFS, and a card showing **Apply** means that the company still has to apply.